A ski resort's snow-report agent sometimes logs a failure and then finishes the report anyway. The developer's terminal script never shows those finished reports, because it stops listening as soon as the failure appears.

In Claude Managed Agents (beta), a `session.error` event is no reason to leave an `ant` CLI stream-reading loop, because the session may retry. The loop should print the error and go on reading. With the stream opened using `--transform '{type,text:content.#(type=="text").text,err:error.message}' --format jsonl`, the message sits in `err`:

```sh
case $(jq -r .type <<<"$event") in
  session.status_idle|session.status_terminated) break ;;
  session.error) printf '\n[Error: %s]\n' "$(jq -r '.err // "unknown"' <<<"$event")" ;;
  agent.message) jq -r '.text // empty' <<<"$event" ;;
esac
```

The error branch contains no `break`. When an event carries no message, `// "unknown"` supplies a fallback, so the screen shows `[Error: unknown]`. The loop requires `ant` 2.14.1 or later and `jq`.